Ravi is the administrator rolling out his company's LLM gateway, the proxy that sits between Claude Code and the model provider. His checklist lists every place where staff use Claude Code, and he is looking for where to enter the gateway address for the sessions that run in the cloud and for Claude Tag.

Those two entries come off the routing checklist, because Claude Code cloud sessions and Claude Tag aren't part of a gateway deployment. The surfaces that Ravi can configure for the gateway are the CLI, the VS Code extension, the Claude desktop app, Claude Code GitHub Actions, and the Agent SDK. If he decides that staff should not use cloud sessions, he can turn them off through the Admin console controls.